An event ticketing site has a refund agent on Claude Managed Agents, and risk detection has flagged it during a busy sale. The administrator needs time to correct the agent's tools and doesn't want it handling requests in the meantime.

Pausing the agent covers that gap. The sequence is:

1. On the page with the agent's findings, click **Pause agent** and confirm.
2. Apply the fix, and update the existing sessions, which keep the tools that they started with.
3. Click **Resume**, then confirm with **Resume agent**.

While paused, the refund agent's running sessions are stopped and new sessions are blocked. The pause has a cost: it ends the sandboxes of all the agent's sessions, and resuming doesn't restore them.